**Q: I added a handler for `session_state_changed` in my TypeScript Agent SDK app and it never fires. What gives?**

These messages are opt-in. To receive `SDKSessionStateChangedMessage` (`type: "system"`, `subtype: "session_state_changed"`), set this environment variable:

```bash
export CLAUDE_CODE_EMIT_SESSION_STATE_EVENTS=1
```

Once it is set, the message arrives when Claude Code reports the session's state, in a `state` field of `idle`, `running` or `requires_action`. Despite "changed" in the name, Claude Code can report the same state more than once. Read each message as the session's current state rather than as a transition. If you trigger an action such as a sound on a change, compare the new value with the last one you stored first.